**`oidc.use_pkce` (Claude apps gateway)**

`use_pkce` controls whether the Claude apps gateway sends a PKCE (Proof Key for Code Exchange) challenge, using the S256 method, on the authorization request to your identity provider. The field is optional in `gateway.yaml` and defaults to `true`. Set it to `false` only if the identity provider rejects PKCE for this confidential client.

```yaml
oidc:
  use_pkce: false
```